Hours per week saved on writing copy and validating character counts, and more room for copy experiments and faster iteration, are the benefits Anthropic's January 2026 article credits to a tool built by growth marketer Austin Lau. The tool looks at existing campaign and ad performance data to learn which messaging resonates with prospects. It is his Google responsive search ads workflow, built in Claude Code.